**Q: I'm guessing the guardrail limits and the feature switches for the commerce-agents merchant agent are both set in one config object. Have I got that right?**

Yes. Both belong to `MerchantAgentConfig`, which is defined in `config.py` of the `merchant_agent` package in Anthropic's repository anthropics/commerce-agents. It holds the analysis settings and budgets, the `enable_*` system switches, the guardrail limits, approval, `stage_shows_preview`, and the grounding lexicons.

Constructing a `MerchantAgentConfig` is one of the two things a deployment does; the other is implementing the `MerchantBackend` interface. One of the switches shows its effect in the tool list: when `enable_analysis` is set, `tools/registry.py` adds the `run_analysis` tool to the merchant agent's tool contracts.